**Q: I figured more detail is always better, so my first `status: "running"` result to `claude-opus-5-6` has "112 passed, 0 failed" plus the text of the page under test. Anything wrong with that?**

Two things. With async tools on the Claude Messages API, a call's first running result should be short, because content that reads like a final outcome can lead Claude to treat the call as finished. A partial tally like yours reads that way. That first result should also leave out text from sources outside your control, which may well describe the page's text.

Say only that the work is running and what identifies it:

```json
{ "type": "tool_result", "tool_use_id": "toolu_01", "status": "running", "content": "Test run job-9 is still running." }
```

Send the work's output in late results, which are further `tool_result` blocks with the same `tool_use_id`.